**Q: To save tokens on the Claude API, I boiled our long rulebook down to a short list for the deciding model. It failed one eval case because I'd left out an exception. If I add that clause, am I done?**

Probably not. The Claude Cookbook's "Cost Optimization on the Claude API" (August 9, 2026) hit the same problem in a decomposed agent, where Haiku subagents gathered facts and Sonnet decided from a rule card condensed from an underwriting manual. One missing exception held it at 9/10.

Restoring that clause would have passed the ten-claim eval, but the manual carries dozens of similar carve-outs, and the next claim would find the next omission. The guide identifies flattening a manual into a rule list as the point where task decomposition gives up accuracy.